Double-counting results when an accrual entry is left without auto-reversal, an error called a missing reversal. A different problem arises when circumstances change but a recurring accrual is never updated to reflect them, and that is known as a stale accrual. These names and descriptions are given by the `journal-entry-prep` skill, which belongs to the finance plugin in Anthropic's knowledge-work-plugins repository on GitHub.